**Q: Hi! Our team is in Asia-Pacific. What AWS regions can we pick for the bucket that stores our Enterprise Frontier Safeguards data, and does the choice move Claude's processing closer to us?**

Two Asia-Pacific regions are supported: `ap-northeast-1` and `ap-southeast-2`. The other five options for customer-owned storage in Enterprise Frontier Safeguards (EFS, in beta) are `us-east-1`, which is the recommended one, `us-east-2`, `us-west-2`, `eu-central-1`, and `eu-west-1`. The bucket's KMS key goes in the same region as the bucket.

Processing doesn't move. The region decides where AWS stores the bucket's objects, and it has no effect on where model inference runs or where Anthropic processes your data. Settle the choice before you create the bucket, since you can't change its region later.